**What falls inside a prefix check**

Prefix checks look at three parts of a Claude API request: `system`, `tools`, and messages. The API runs one when a request sends thinking blocks back to a model with preserved thinking, such as Claude Opus 5.6 or Claude Haiku 5.5. It confirms that the content before each block is unchanged since Claude produced it. Request parameters sit outside that comparison. You can alter `model`, `effort`, `max_tokens`, `tool_choice`, `metadata`, `thinking.display`, and other parameters from one request to the next, and the check sees no change.